To reach the interactive plugin panel in Claude Code, you need a session that is already running, and you open the panel by typing a command at the Claude Code prompt. That command is `/plugin`. Only Claude Code understands it: no executable by that name exists for your shell to launch, which is why entering it at a Bash, Zsh or PowerShell prompt produces an error instead of the panel.